Half-finished function calls occasionally reach a landscaping firm's quote builder, which has Claude submit a long materials list through a tool. The cause is the request's token limit: a Claude Messages API response cut off there has `stop_reason: "max_tokens"`, and an incomplete tool use block can only be completed by retrying with a higher `max_tokens`.

Without strict tools, this Python check decides whether to retry:

```python
if response.stop_reason == "max_tokens":
    if response.content[-1].type == "tool_use":
        response = client.messages.create(
            model="claude-opus-5-6",
            max_tokens=4096,
            messages=messages,
            tools=tools,
        )
```

Strict tools change the rule. The response can leave out the cut-off call entirely, so the last-block test may miss it, and the app should retry with a higher limit after every `max_tokens` stop. When a request enables Resumable Messages (beta), that feature's steps replace this sample.